If a contributor to the Claude for Financial Advisors project learns of facts or circumstances that would make their representations under the contributor agreement inaccurate, they have agreed to tell Anthropic, PBC. The duty applies to inaccuracy "in any respect," and it concerns what the contributor becomes aware of. Anthropic, PBC owns and manages the project, and the obligation appears as Section 8, titled "Notification," of its Individual Contributor License Agreement v2.2.